If a question scrolls past during employment-legal setup and I never answer it, does it quietly end up blank in my config?

It shouldn't. The cold-start-interview skill of the employment-legal plugin in anthropics/claude-for-legal forbids writing a configuration with silent gaps. Before writing, Claude is told to review the interview, list every question that was skipped or answered with a placeholder, ask whether you want to fill any now or leave them as placeholders, and wait for your answer. Each placeholder is meant to be a deliberate choice of yours. The skill also restricts its LIMITED DATA flag: it applies only to documents the user chose to skip, "not to questions the interview skipped on them."